**Letting searches run freely while bookings still need a yes**

Staff who book meeting rooms through Claude don't want to approve each search, but they do want to approve each booking. Manual mode, in which Claude in chat asks for confirmation before using a tool, lets a person mark a tool as always allowed. If one MCP tool handled both searching and booking, always allowing searches would allow bookings too. That is why an MCP server should keep reading data and changing data in separate tools, such as `find_available_rooms` for lookups and `book_room` for changes.